After retyping the tunnel services into his team's existing compose file, an engineer on a wedding-venue booking product finds that the connector container gets nowhere when it dials `localhost:8080`. He considers publishing the port as a fix.

The reference Compose file for MCP tunnels on Claude Platform (research preview) solves this differently: `cloudflared` shares the network namespace of `mcp-proxy`, so `localhost:8080` reaches the proxy. He had dropped the `network_mode` line. The relevant keys, with images and hardening omitted, are:

```yaml
cloudflared:
  command: tunnel --no-autoupdate run --url http://localhost:8080
  environment:
    - TUNNEL_TOKEN
  network_mode: "service:mcp-proxy"

mcp-proxy:
  volumes:
    - ./config/mcp-proxy.yaml:/etc/mcp-gateway/config.yaml:ro
    - ./data:/data:ro
```

`cloudflared` takes the tunnel token from the `TUNNEL_TOKEN` environment variable. The proxy gets two read-only mounts: its configuration file at `/etc/mcp-gateway/config.yaml` and the `data` directory at `/data`.